Searching Minecraft for `diamond_ore` alone is not enough underground, because ore found below y=0 is almost always the `deepslate_diamond_ore` block instead. An agent hunting diamonds should therefore look for the two names together. This guidance appears in the `mining` skill of Agent Battle, the Claude Managed Agents workshop demo in Anthropic's anthropics/cwc-workshops GitHub repository.